Wanting more than the minimum from Claude means saying so in the prompt. With Claude Haiku 4.5 and with Claude 4.6 and later models, do not count on a vague request to convey that extra features are welcome. For a dashboard, follow "Create an analytics dashboard" with these words:

```text
Include as many relevant features and interactions as possible. Go beyond the basics to create a fully-featured implementation.
```

The expanded prompt works better than the bare one. Anthropic files this explicit-request advice under the prompting principle named "Be clear and direct."